A marketing-copy product mixes Claude Opus 5.5 and Claude Haiku 5.5, and its team wants to stay with AWS. A retail customer asks to decide who holds its safety data. The developer finds that Amazon Bedrock covers only a few models for this and concludes that AWS is ruled out.

There are two AWS routes, and they differ. The feature is Enterprise Frontier Safeguards (EFS) for customer traffic, which stores eligible customers' safety data in a bucket held by the vendor or the customer. On Claude Platform on AWS it is in beta on the Messages API, with support listed as "All models". Amazon Bedrock (bedrock-runtime), also in beta, lists just Claude Fable 5.2, Claude Fable 5.1 and Claude Fable 5.

Claude Platform on AWS is thus the AWS route for this model mix. The team follows the "Setup on other platforms" steps and needs Anthropic's approval to offer EFS.